Loan officers come and go at Carla's brokerage: one joins, one transfers, one steps down, one leaves and later returns. As the administrator, she wants to know whether Claude can cover each of those moments in nCino Mortgage.

The Claude marketplace plugin nCino Mortgage Admin MCP lists tools that all begin with the prefix `ncino_mortgage_`, and its loan officer tools include these six:

```
ncino_mortgage_create_loan_officer
ncino_mortgage_get_loan_officer
ncino_mortgage_change_loan_officer_org
ncino_mortgage_demote_loan_officer
ncino_mortgage_disable_loan_officer
ncino_mortgage_enable_loan_officer
```

The names line up with Carla's cases. There is a tool to create a loan officer, one to get an existing loan officer, and one to change the org that a loan officer belongs to. Demoting has its own tool, and disabling and enabling form a pair. Carla asks for the change in conversation with Claude instead of clicking through the console.